**Can I get more than 128K output tokens from Claude? I heard about a 300k option and want it for Claude Mythos 5.1.**

The option exists, but Claude Mythos 5.1 isn't on the list of models for it. It's a beta feature of the Message Batches API: the `output-300k-2026-03-24` beta header allows up to 300k output tokens on these models:

- Claude Opus 5.5, Claude Opus 5, Claude Opus 4.8, Claude Opus 4.7, Claude Opus 4.6
- Claude Sonnet 5.5, Claude Sonnet 5, Claude Sonnet 4.6
- Claude Haiku 5.5

The 128K figure you mentioned is the max output of Claude Mythos 5.1 on the synchronous Messages API.